`client.messages.parse(...)` is the Python SDK method used for data extraction with structured outputs, the Claude Platform feature that makes a response follow a JSON schema. It is called on an `anthropic.Anthropic()` client, and its `output_format` argument takes a Pydantic `BaseModel` class that describes the fields to extract.

```python
import anthropic
from pydantic import BaseModel


class Invoice(BaseModel):
    invoice_number: str
    total_amount: float


client = anthropic.Anthropic()
invoice_text = "Invoice #12345, Total: $500.00"

response = client.messages.parse(
    model="claude-opus-5-6",
    max_tokens=4096,
    output_format=Invoice,
    messages=[
        {"role": "user", "content": f"Extract invoice data from: {invoice_text}"}
    ],
)
```